**Starting one team's conversations at a chosen effort level**

To have a particular team in a Claude Enterprise organization begin new conversations at a specific effort level, give the team's custom role a starting effort of its own. The value covers new conversations on the model that the role uses as its default. It must stay at or below the maximum effort the organization permits for that model, known as the organization's effort cap. The setting is called the role's default effort level, and it reaches members with the "Custom" role only.